**Q: I came across the `claude-code/` folder in the anthropics/claude-code-playground repo on GitHub. I'm new to Claude Code, so should I treat it as Anthropic's recommended way to configure things?**

No. The directory, titled "Claude Code setups", shows how people on the Anthropic DevRel team actually configure Claude Code, with one kind of setup in each subdirectory. Its README is explicit about their status: "These are personal setups shared as-is, not recommendations." The repository's top-level README makes the same point, saying that the playground is not an official Anthropic product and that its contents should be read as "here is what we did", not "here is what you should do". It also warns that examples may break as Claude Code, the Claude API and the models change.